**Q: Doesn't MCP support JSON-RPC batching? I remember it being added.**

You remember correctly, but it didn't last. JSON-RPC batching entered the Model Context Protocol in specification revision `2025-03-26` and was removed in revision `2025-06-18`. That was a single release later, and there was no deprecation period in between.

SEP-2596, the Specification Feature Lifecycle and Deprecation Policy (created 2026-04-17), cited this episode as one of several feature retirements that had been handled ad hoc. In response it introduced the Active, Deprecated and Removed feature states along with a minimum window between deprecation and removal, so that SDK authors and implementers have a predictable timeline for migrations.